"Do we really need all these parts?" asks Kofi, an engineering manager who suspects that his team's agent designs carry pieces that do nothing. He would like to see for himself what breaks when a piece is taken away.

The Chief of Staff breakout in Anthropic's agent-sdk-workshop repository suggests two removal experiments, both made in `config.py`. In the first, he removes the `memory` tool and observes how much worse the agent gets at remembering the executive's stated preferences between runs. In the second, he removes sub-agents entirely. These are the helpers that the main agent delegates to, and the starting config enables `summarizer` and `writer`. He then checks whether the drafts get messier when the agent cannot delegate to `writer`. After each change he runs `./workshop breakout chief-of-staff` from the repo root and reads the output.